`.claude/brand-voice.local.md` is the settings file that the Brand Voice plugin's discover-brand skill tells Claude to read, if it exists. Claude extracts from it the company name, the enabled platforms, the search depth preference (standard or deep), the max sources limit, and any locations listed under "Known Brand Materials". Without this file, discovery proceeds with all connected platforms and standard search depth.